**`meeting_assistant_access_failed` (MeetingAssistantAccessFailed object)**

The `meeting_assistant_access_failed` activity, listed by the Claude API's Compliance endpoint `GET /v1/compliance/activities`, records that a request to start or stop the Claude Meetings assistant was refused. Besides `actor`, it has a required `reason` field explaining the refusal. Six values are possible: `external_attendees`, `feature_disabled`, `not_authorized`, `restricted_org`, `unspecified` and `unverifiable`. The optional fields are `id`, `created_at`, `organization_id` and `organization_uuid`.